**Claude Code's `/config` only lists a few time formats, so custom ones aren't possible, right?**

Custom formats do work. The `/config` menu shows only the presets, but the underlying `timeFormat` key also takes a strftime pattern, a format string built from `%` directives. You have to write the pattern into a settings file yourself, such as `~/.claude/settings.json`:

```json
{
  "timeFormat": "%H:%M"
}
```

Times in the turn duration message and the transcript viewer then look like `18:05`. Claude Code reads any value with a `%` in it as a pattern. A value that has no `%` and isn't one of the presets (`"auto"`, `"12-hour"`, `"24-hour"`, `"24-hour-utc"`) is handled as `"auto"`. The key requires Claude Code v2.1.257 or later.